**Message threads on Amazon Bedrock: yes or no?**

Bedrock wasn't on the launch list. Message threads, the Messages API feature that kept a conversation on the server so later requests sent only new messages, entered beta on November 2, 2026 with the `message-threads-2026-08-12` beta header. Four platforms had them:

- Claude API
- Claude Platform on AWS
- Claude Models on Google Cloud (Anthropic managed)
- Claude in Microsoft Foundry

For AWS users, Claude Platform on AWS was the named option. Google Cloud had a similar split: the Anthropic managed offering was listed, and Claude Models on Google Cloud (Google managed) was not.